# Event log or live progress display: choosing a todo view in the Claude Agent SDK

An application built on the Claude Agent SDK can follow Claude's todo list in two ways. Both need the Task tools (`TaskCreate`, `TaskGet`, `TaskUpdate`, `TaskList`). In Claude Code v2.1.268 and later, those are on by default only for Claude Opus 4.7, Claude Sonnet 4.6, Claude Haiku 4.5 and earlier models. Other models need an opt-in such as `CLAUDE_CODE_ENABLE_TODO_TOOLS=1` in the `env` option.

**Pick an event log when a record of activity is enough.** In Python this takes four imports from `claude_agent_sdk`: `query`, `ClaudeAgentOptions`, `AssistantMessage` and `ToolUseBlock`. The code runs `async for message in query(...)`, passes over messages and blocks of other types, and prints a line whenever a block's `name` is `TaskCreate` or `TaskUpdate`.

**Pick a tracker when the application maintains a display.** A `TaskTracker` class watches the same two tool calls but stores tasks in a map keyed by task ID and redraws a summary after every change. The summary gives the number of completed and in-progress tasks. For an `in_progress` task it shows the `activeForm` label, or the `subject` if the task has no `activeForm`.

**The deciding difference is the ID.** A `TaskCreate` input does not contain the ID assigned to the task. A log that reads only assistant messages therefore cannot link updates to the tasks they change. The tracker gets the ID as `task.id` from the `tool_use_result` field of the user message that carries the matching `tool_result` block.

Whichever view the application uses, Claude has its own way to review the work in a session with these tools: `TaskList` returns the list, and `TaskGet` returns one task's full details.